`agent_with_overrides` is a form of the `agent` parameter used when creating a session in Claude Managed Agents. It replaces parts of a stored agent's configuration for a single session. The object takes the agent's `id`, an optional `version` (leaving it out means the latest), and any of `model`, `system`, `tools`, `mcp_servers` and `skills`. Typical uses are trying a different model or granting an extra tool without versioning the agent.